**Listing RBAC Roles from a terminal**

To fetch a Claude Enterprise organization's RBAC Roles from the command line, send a GET request with curl to the Claude API:

```bash
curl https://api.anthropic.com/v1/organizations/rbac_roles \
    -H 'anthropic-version: 2026-10-21' \
    -H "Authorization: Bearer $ANTHROPIC_API_KEY"
```

The second header carries the key as `Bearer $ANTHROPIC_API_KEY`. The first header, set here to `2026-10-21`, is optional for this endpoint and is named `anthropic-version`. This call is List RBAC Roles, and it works for Claude Enterprise organizations only.